**Pinned model IDs and the context window in Claude Code**

A pinned model ID is the version-specific value set in a variable such as `ANTHROPIC_DEFAULT_OPUS_MODEL` so that a Claude Code alias like `opus` points at one exact model. Its context window follows from the model that Claude Code matches it to. A match happens, for example, when the ID contains the model's Anthropic API ID: the Amazon Bedrock ID `us.anthropic.claude-opus-4-8` contains `claude-opus-4-8`, so it matches Opus 4.8. A `modelOverrides` entry that maps a model to the ID produces a match too.